For a quarterly review, a data engineer at a university wants one consistent trend line. Her plan is to pull the past months again so that they reflect the latest counting method, then label each conversation by the method that was applied to it.

The Claude Enterprise Analytics API supports neither step for the session-counting change announced on Nov 20, 2026. Earlier activity isn't recounted, so fetching it again won't apply the new rule. The API also doesn't say which rule, old or new, counted a given chat.

The old rule counted a chat as a session after it moved into a Cowork cloud sandbox. The new one counts it from Claude's first successful Bash command, file creation or file edit each UTC day until that day ends. Because chats switch gradually, her figures from the rollout period can mix both rules without a label.